**Q: Does Anthropic's `/kb-article` skill have a checklist of parts that every knowledge base article needs, whatever its type?**

Yes, the skill in the customer-support plugin of anthropics/knowledge-work-plugins lists five universal elements that every article should include:

1. A title that is clear and searchable and describes the outcome or problem, without internal jargon.
2. An overview of 1-2 sentences explaining what the article covers and who it's for.
3. A body structured to suit the article type, whether how-to, troubleshooting, FAQ, known issue, or reference.
4. Related articles, meaning links to relevant companion content.
5. Metadata, made up of category, tags, audience, and last updated date.